**`/plugin configure` and `claude plugin configure`**

These two Claude Code commands set a plugin's `userConfig` values, the options the plugin declares, after the plugin is already installed. Typed inside a session, `/plugin configure` opens the configuration dialog for the plugin you name:

```text
/plugin configure my-plugin@my-marketplace
```

The shell counterpart, `claude plugin configure`, reports which options are still unset and saves values that you pipe to it on stdin. That shell command is available only in Claude Code v2.1.285 or later.